**Must the target service account belong to the workspace?**

Whether a service account has to belong to the workspace its federated token is scoped to depends on how the Claude API federation rule was enabled. Membership in the default workspace is implicit, so that case is already covered. No check is enforced for a rule bound solely through the legacy `workspace_id`. Membership is required, however, for rules enabled through the `workspace_ids` list or through `applies_to_all_workspaces`.